**Phrases that call for browsing community legal skills**

Requests worded as "find a skill for", "what's out there for", "search skills" or simply "browse" are all ways of asking which community legal skills are available. A wish to put another registry (a collection of such skills) on the watchlist is handled in the same place. In the Legal Builder Hub plugin from Anthropic's GitHub repository anthropics/claude-for-legal, these are the situations the `registry-browser` skill is written to handle.